**Q: On Windows, Claude always refused `cd out && rm -rf *` in Git Bash, even with Auto mode on in the Code tab. Is that still a hard no?**

No longer in every case. For third-party (3P) deployments, Claude Desktop v20.3155.1 (2026-12-24) improved Auto mode in the Code tab on Windows. Its safety check began to decide on deletes in Git Bash that don't spell out what they remove, such as:

```bash
cd out && rm -rf *
```

Claude used to refuse these commands. After the change, the outcome is up to the safety check, which is not a promise that the delete runs. The refusal remains where a deny or ask rule covers files or Bash commands, so check for such a rule if Claude still declines.